**My app has to turn sales numbers into a spreadsheet with charts, plus a formatted PDF summary. Does Claude have anything off the shelf?**

Yes, two of Anthropic's four pre-built Agent Skills cover this. `xlsx` creates Excel spreadsheets, analyzes data, and generates reports with charts. `pdf` generates formatted PDF documents and reports. The remaining two are `pptx`, which creates presentations, edits slides, and analyzes presentation content, and `docx`, which creates Word documents, edits content, and formats text. All four are ready for immediate use.

With the Messages API, list each Skill's `type` and `skill_id` in `container.skills` and include the code execution tool, since Skills run in its container. The pre-built document Skills are available on claude.ai, the Claude API, and some cloud platforms, but not in Claude Code.